`IBOMeeting` is the object that represents one breakout room in the Zoom Windows Meeting SDK. `GetBOName()` returns the room's name, `GetBOUserList()` returns the IDs of its users, and `GetBOUserStatus(userId)` returns a `BO_USER_STATUS` value for one of them. For a user's name, the app turns to `IBOData`, the Data role's interface, and calls `GetBOUserName(userId)`. In the code, `room` is an `IBOMeeting*` and `data` is an `IBOData*`.

```cpp
IList<const zchar_t*>* users = room->GetBOUserList();
if (users) {
    for (int j = 0; j < users->GetCount(); j++) {
        const zchar_t* userId = users->GetItem(j);
        BO_USER_STATUS status = room->GetBOUserStatus(userId);
        std::wcout << L"    - " << data->GetBOUserName(userId)
                   << L" (status: " << status << L")" << std::endl;
    }
}
```